While preparing an upgrade, the sole developer at a flower wholesaler rereads the line that connects her agent server to its managed database. It has a host, a user and a password, and nothing that guards against the wrong machine answering.

For self-hosted Claude Managed Agents 0.20.0, this is a listed security risk: an impostor host can collect the database password. Every connection string that uses a password should include one of these options:

```
sslmode=verify-full
```

```
require_auth=scram-sha-256
```

The second option works only if the database and any connection pooler support SCRAM authentication. If her pooler doesn't, `sslmode=verify-full` is the remaining choice. On Docker Compose, the stack's own connection string needs no change, so the check is for other strings such as hers.